**Seven report requests, judged against the grouping limits**

Each request below goes to the Usage and Cost Analytics API and groups by project or project tag (a key and value on a project), a beta feature under the header `analytics-usage-cost-2026-08-24`. In these limits, "another dimension" means any `group_by[]` entry other than `claude_project_id`, project tags, `cost_type` and `token_type`. Breaking a limit produces a `400` error.

| # | Grouped by | `time_bucket_width` | Range | Verdict |
| --- | --- | --- | --- | --- |
| 1 | project, `cost_type`, 3 tags | not set | 31 days | Within limits |
| 2 | project, 6 tags | `1d` | 10 days | `400` |
| 3 | project, `model` | `1d` | 14 days | `400` |
| 4 | 1 tag | `1h` | 3 days | Within limits |
| 5 | 2 tags | `1m` | 1 hour | `400` |
| 6 | project, `model` | `1h` | 1 day | `400` |
| 7 | project, `rbac_group_id` | `1d` | 1 day | `400` |

Request 1 gets the full 31 days because `cost_type` is exempt and the width is unset. Request 2 has one tag more than the 5 allowed. In request 3, `model` shortens the longest range to 3 days, although up to 5 tags would remain available.

Request 4 sits exactly at the hourly maximum. Request 5 is inside the 6-hour maximum for minute buckets, but `1h` and `1m` each allow only 1 tag. Request 6 fails because neither width is supported alongside another dimension. Request 7 pairs project grouping with `rbac_group_id`, which is disallowed, as is the `rbac_group_ids[]` filter.

The table assumes that `ending_at` is sent wherever a width is set or another dimension appears, since either one makes it required. Separately, `group_by[]` holds at most five dimensions: `claude_project_id` takes one of them, and tags take none.